Does a developer need a separate step to get an agent's tools cached alongside its instructions? In Claude API prompt caching, a single breakpoint handles both. The tools are rendered first and the system prompt second, so whatever marks the end of the system prompt also encloses the tools. That mark is `cache_control` on the final text block of `system`:

```json
"system": [
  {"type": "text", "text": "<role description>"},
  {"type": "text", "text": "<operating rules>", "cache_control": {"type": "ephemeral"}}
]
```

With this request, `tools` and both system blocks are cached together.